Elena builds an index of engineering specs. She pastes each spec and each excerpt into one string per Claude request and wants the repeated spec text cached.

The Python function `situate_context` in the Claude Cookbook contextual retrieval guide (September 13, 2024) splits one user message into two text blocks:

```python
def situate_context(doc: str, chunk: str) -> str:
    response = client.messages.create(
        model=MODEL_NAME,
        max_tokens=1024,
        temperature=0.0,
        messages=[
            {
                "role": "user",
                "content": [
                    {
                        "type": "text",
                        "text": DOCUMENT_CONTEXT_PROMPT.format(doc_content=doc),
                        "cache_control": {"type": "ephemeral"},
                    },
                    {
                        "type": "text",
                        "text": CHUNK_CONTEXT_PROMPT.format(chunk_content=chunk),
                    },
                ],
            }
        ],
    )
    return response
```

`client` is the Anthropic Python SDK client and `MODEL_NAME` holds the Claude model name. `DOCUMENT_CONTEXT_PROMPT` wraps the full document in `<document>` tags, and `CHUNK_CONTEXT_PROMPT` wraps the chunk in `<chunk>` tags and requests a succinct situating context.

Only the first block, the document, carries `cache_control`, so prompt caching covers the text shared across chunks. The chunk block has none. Elena reads the generated context from `response.content[0].text`.